A developer can push repeatedly to a draft pull request without adding to the organization's review count, and the same is true of pushes to a pull request that comes from a fork. The reason is that Claude Code Review, the pull request review feature of Claude Code, leaves both drafts and fork pull requests out of its automatic reviews.